For a weekend hackathon, a three-person team at a parking app company wants to build a weekly digest of administrative changes in their Claude account. They have no Claude Enterprise plan and assume that this rules the idea out.

The digest needs only the Activity Feed, the Compliance API's record of who did what and when, and testing it requires no Claude Enterprise organization. An organization admin enables the Compliance API on an eligible standalone Claude Console test organization, creates a new Admin API key, and queries the feed with it. Test organizations go through the same enablement process as production ones.

Eligibility can be checked first at `platform.claude.com/data-controls/compliance`. If that page returns a page-not-found error, or loads without the **Compliance API** section, the organization is not eligible for self-service enablement.